A solo developer selling a sheet-music practice coach has to set a monthly subscription price, and wants to know how his own Claude spending is calculated before he picks a number. His backend uses Claude Platform on AWS, which gives access to Anthropic's Messages API and other features through an AWS account, with billing integrated through AWS Marketplace.

The term to look up is Claude Consumption Unit. Pricing for Claude Platform on AWS involves Claude Consumption Unit rates, and they're covered under Claude Platform on AWS pricing at https://platform.claude.com/docs/en/about-claude/pricing#claude-platform-on-aws-pricing. He should base his estimate on those published rates.

Once testers are using the coach, he can check the estimate against real numbers. The Claude Console at platform.claude.com shows usage and cost, and he signs in to it through the AWS Console.